**My `ui.press` hook used to fire for every mod's controls with no filter at all. After updating Claude Code it ignores the other mods. Bug?**

That's the behavior from Claude Code v2.1.323 on. Before that version, a hook with no `plugin` ran for every mod. Now a hook on `ui.press`, `ui.input`, `ui.select`, or `ui.focus` doesn't run for other mods' controls unless its matcher, the filter passed as the second argument to `on`, includes `plugin`. In the same way, a `ui.render` hook without `plugin` skips other mods' panes and their rows above the prompt.

To get those events again, add `{ plugin: 'other-mod' }` for one mod, named without its marketplace, or `{ plugin: '*' }` for all of them on v2.1.323 or later.